Attaching a customer-managed encryption key (CMEK) to a Claude Platform workspace is permanent. After the attachment, the key can't be removed from that workspace, and no other key can replace it. Deleting the key, for example a Google Cloud KMS key, leaves Anthropic unable to recover the data that the key protects.